**Questions and answers: what Claude Code waits for the user to ask for**

Several Claude Code changes between versions 2.1.178 and 2.1.183 make an action depend on an explicit request or setting from the user.

*Will auto mode discard my uncommitted changes?* Auto mode, in which a classifier reviews the agent's actions, has blocked `git reset --hard`, `git checkout -- .`, `git clean -fd` and `git stash drop` since 2.1.183 when you did not ask to discard local work.

*Can it amend an existing commit?* The same release blocks `git commit --amend` when the agent did not make that commit in the current session.

*What about tearing down infrastructure?* From 2.1.183, auto mode blocks `terraform destroy`, `pulumi destroy` and `cdk destroy` unless you asked for the specific stack.

*How do sandboxed commands get to send Apple Events?* Version 2.1.181 added `sandbox.allowAppleEvents`, an opt-in setting that lets them do so on macOS.

*How do I quiet mobile push notifications at my desk?* Set the `CLAUDE_CLIENT_PRESENCE_FILE` environment variable, also from 2.1.181, to a marker file, and notifications are suppressed while you are at the machine.

*Does any mention of "workflow" in a prompt trigger the workflow keyword?* Not since 2.1.178. The keyword responds only to explicit phrases like "run a workflow" or "workflow:".

*Can `/bug` submit an empty report?* No. Version 2.1.178 made a description required before submitting, and it stopped model-refusal text from being used as the GitHub issue title.